**Why `-p 6274:6274` is unsafe for the MCP Inspector**

A backend that spawns processes, along with the page that reveals its token, ends up on the local network if the MCP Inspector container (`ghcr.io/modelcontextprotocol/inspector`) is started with a bare `-p 6274:6274`, since that form publishes on all host interfaces. Write `-p 127.0.0.1:6274:6274` instead, and keep that prefix on each additional port. Inside the container the Inspector does bind the wildcard address, which `-p` needs in order to reach it. The image allows that with `DANGEROUSLY_BIND_ALL_INTERFACES=true`, a variable whose scope is the container's interfaces rather than the host's.